The hex value `#d97757` is an orange that ranks first among Anthropic's accent colors. Second in rank comes the blue `#6a9bcc`, and third comes the green `#788c5d`. The labels for these ranks are "Primary accent", "Secondary accent" and "Tertiary accent", and they appear under "Accent Colors" in the brand-guidelines skill, whose file is `skills/brand-guidelines/SKILL.md` in Anthropic's anthropics/skills repository.